**`Anthropic::Client.new` with no arguments (Ruby SDK)**

Called without arguments, `Anthropic::Client.new` builds an Anthropic Ruby SDK client that resolves its credentials from the environment. The credential can be the `ANTHROPIC_API_KEY` variable, the `ANTHROPIC_AUTH_TOKEN` variable, or a profile created by signing in with `ant auth login`, a command of the `ant` CLI.

```ruby
require "anthropic"

client = Anthropic::Client.new
```

This default form is the preferred one for local development, including work on Claude Managed Agents, and it avoids hardcoding a key.